"I need to ship this local server to people who don't have Python. How do I get Claude's help with that?" asks a freelance developer whose server automates a desktop app.

Anthropic's mcp-server-dev plugin, in the anthropics/claude-plugins-official repository, includes a skill for this called `build-mcpb` (version 0.1.0). An MCPB is a local MCP server bundled with its runtime. The skill is meant to trigger on requests such as "package an MCP server", "bundle an MCP", "make an MCPB", "ship a local MCP server" or "distribute a local MCP". Discussing ".mcpb files" or mentioning a bundled Node or Python runtime also qualifies. It further applies when a server interacts with the local filesystem, desktop apps or the OS and must be installable without the user having Node or Python set up, which matches this developer's case.